**Q: inference_geo on Managed Agents. Separate beta header? Min SDK version?**

No separate header. `inference_geo`, the setting that pins which geography serves an agent's model requests, uses the standard Claude Managed Agents beta header, `managed-agents-2026-04-01`. The Python SDK needs `anthropic>=0.121.0` for the typed field, so upgrade if your installed version is older.

In a notebook:

```python
%pip install -qU "anthropic>=0.121.0" python-dotenv
```

Then set up the client and the header list:

```python
import anthropic

BETAS = ["managed-agents-2026-04-01"]
client = anthropic.Anthropic()
```

Pass `betas=BETAS` on your Managed Agents calls, such as `client.beta.agents.create` and `client.beta.sessions.create`.